After two weeks of holiday, a marketing lead comes back to a full calendar and no idea what was settled in her absence. Reading every thread would take her the whole morning.

The catch-up skill in the Glean plugin for Claude addresses this situation. It catches a user up on what they missed while away, covering meetings, decisions, action items, mentions and important threads. It works from a defined time window, which in her case is the two weeks she was gone. The skill has trigger phrases, meaning wordings that call it up, and these include "what did I miss" and "catch me up". With the Glean plugin added to Claude, she can use either phrase and state the dates of her holiday.